**How an MCP server says which kind of elicitation it wants**

When an MCP server asks a user for something, the request has to state whether it is an in-band form or an out-of-band visit to a URL. The values are `"form"` and `"url"`, and all `elicitation/create` requests must carry one of them, for example:

```json
"mode": "url"
```

This field is the `mode` parameter. Making it mandatory was one of the breaking changes in SEP-1036, the Model Context Protocol proposal on URL mode elicitation created 2025-07-22. That proposal is Final and does not reflect changes made to the protocol afterward.